**Q: What do people usually watch for with hookify when files are being edited?**

Hookify rules with `event: file` match Edit, Write and MultiEdit operations. The plugin's writing-hookify-rules skill sorts its common regex patterns for these rules into four groups:

- Debug code: `console\.log\(`, `debugger`, `print\(`
- Security risks: `eval\(`, `innerHTML\s*=`, `dangerouslySetInnerHTML`
- Sensitive files: `\.env$`, `credentials`, `\.pem$`
- Generated files: `node_modules/`, `dist/`, `build/`

The backslashes before dots and parentheses make them literal characters in the regex. One example in the skill joins a debug pattern with two security patterns:

```markdown
---
event: file
pattern: console\.log\(|eval\(|innerHTML\s*=
---

Potentially problematic code pattern detected!
```